The first real request against an empty Claude prompt cache has to wait for its prefix to be processed and written. That delay can be moved earlier by sending a request that generates nothing: set `max_tokens` to 0, and the Claude API still performs prefill over the input and stores the prefix up to the `cache_control` marker. Sent at startup or repeated on an interval, this call is known as pre-warming. In Python, where `SYSTEM_PROMPT` is the shared system text:

```python
client.messages.create(
    model="claude-opus-5-6",
    messages=[{"role": "user", "content": "warmup"}],
    system=[{"type": "text", "text": SYSTEM_PROMPT,
             "cache_control": {"type": "ephemeral"}}],
    max_tokens=0,
)
```